**Output styles, slash commands and `max_turns` after migrating to Managed Agents**

Output styles and slash commands from the Claude Agent SDK are applied by your own client in Claude Managed Agents (beta). There are two places to do so: before sending a `user.message` event to the session, or after receiving an `agent.message` event from it. The SDK's `max_turns` option, spelled `maxTurns` in TypeScript, also moves out of the SDK configuration. To keep a turn limit, count the turns in your client code.